**The Publishing setting in Organization settings > Policy**

**Publishing** is a setting found in **Organization settings > Policy** on Claude Team and Enterprise plans. An Owner checks it first when preparing to give a member's skill or plugin to the entire organization. It should be set to either **Open** or **Requires review**. With **Requires review**, the Owner later has to approve the member's request. In organizations whose settings show one **Plugins & skills** page, the **Policy** tab of that page is the place to look.